`"type": "plugin"` marks the object in the example response to `POST /v1/organizations/plugins` in the Claude Enterprise Plugins API. An excerpt:

```json
{
  "type": "plugin",
  "served_version_id": "pluginver_01Km7tL4pR9xF5sU2zV3jP6q",
  "served_version_pinned": false,
  "latest_version_id": "pluginver_01Km7tL4pR9xF5sU2zV3jP6q",
  "owner": { "type": "organization" },
  "created_by": { "type": "api_actor", "api_key_id": "apikey_01Nq9vN6rT2zH7uW4bX5mR8s" }
}
```

The version members are served and the newest version share one `pluginver_` ID, and the plugin is not pinned. The organization owns it, and an API key is recorded as its creator. The full object additionally includes `components`, `reach`, `marketplace_id`, `organization_installation_preference` and `organization_installation_preference_inherited`.